Six read-only attributes describe each RBAC (role-based access control) Group that the public beta Anthropic Terraform provider lists. Two identify the group (`id` and `name`), two record times (`created_at` and `updated_at`), one lists the attached roles (`role_ids`) and one says how the group was created (`source_type`). Together they form the nested schema of each entry in `items`, the list returned by the `anthropic_beta_rbac_groups` data source.